**Total beginner: can the Claude API produce a PowerPoint, and what do I type?** *I know a little Python.*

It can, using Anthropic's pre-built `pptx` Agent Skill. This Python request asks `claude-opus-5-6` for a presentation:

```python
client = anthropic.Anthropic()

response = client.messages.create(
    model="claude-opus-5-6",
    max_tokens=4096,
    container={
        "skills": [{"type": "anthropic", "skill_id": "pptx", "version": "latest"}]
    },
    messages=[
        {"role": "user", "content": "Create a presentation about renewable energy"}
    ],
    tools=[{"type": "code_execution_20250825", "name": "code_execution"}],
)
```

Two arguments make it a Skills request. `container` selects the Skill by its `type` and `skill_id`, and `tools` supplies the code execution tool, which every Skill needs in order to run. Change the text in `messages` to pick another topic. The response includes a `file_id` for each file created, and you download the file through the Files API.